**Why one continued reply reasons first and another doesn't**

A trip-budget agent uses claude-opus-5-6 with thinking on and an MCP server for fare lookups. After a refusal, it sends the partial response to a second model to finish. The logs look inconsistent: some continuations include thinking, and others go straight to text.

The difference follows a rule of fallback credit on Claude Platform (beta, header `fallback-credit-2026-07-01`), where a retry redeems a refusal's token and can continue the refused response. Thinking stays on for a continued response only when the partial output ended with a server or MCP tool result. In every other case the fallback model resumes the text directly.

A refusal right after a fare lookup result therefore keeps thinking on, while a refusal in the middle of a paragraph doesn't. The agent's parser should accept continuations both with and without thinking.